Kwame, a freelance developer, is writing a check for a client that reports the execution permission set for each agent's shell and editing tools. His first draft expects a single text value and does not match the schema of the `anthropic_beta_agents` data source in the Anthropic Terraform provider (public beta).

In `items.tools.agent_toolset_20260401.configs`, the `bash` and `edit` configs each have a `permission_policy`, the permission policy for tool execution. It is not a String. It has three read-only nested attributes, `always_allow`, `always_ask` and `auto`, and none of the three lists any fields of its own.

```text
items.tools.agent_toolset_20260401.configs.bash.permission_policy.always_allow
items.tools.agent_toolset_20260401.configs.bash.permission_policy.always_ask
items.tools.agent_toolset_20260401.configs.bash.permission_policy.auto
```

The paths under `edit` end in the same three names. Kwame rewrites his check around those attributes, with no deeper field to read inside any of them.